A backend developer noticed that a sexual assault hotline can be reached through an encrypted chat app, and he is curious how messages get from that app to the staff's own software.

William Bondurant, CTO of RAINN (the Rape, Abuse & Incest National Network), described the build in a Q&A with Anthropic. Signal provides a command-line interface (CLI) that developers can use to build connectors into support platforms. RAINN's work had four parts:

1. Taking that CLI.
2. Wiring it into AWS, where RAINN runs.
3. Piping the conversation into RAINN's victim services console, the tool its support specialists already use.
4. Implementing the redaction logic, which wipes personal details such as an address.

The redaction step exists because, in RAINN's case, everything has to be anonymous and confidential. Bondurant said the team shipped the full Signal integration in roughly 30 days with Claude Code.